**Q: I keep opening the wrong page in Claude Desktop's Enterprise Admin Console. What belongs to Connection, and what belongs to Capabilities?**

Both pages are under **Organization settings > Desktop 3P**.

**Connection** holds the inference provider, authentication, request headers, models, cost-estimate rates, and **Desktop sign-in**.

**Capabilities** holds Unified Claude and Code, allowed folders and hosts, permission modes, tool policy, the built-in browser, users' own skills and plugins, skill scanning, Design and Slides, organization instructions, and **Claude.ai data import**.

To change the models, then, open **Connection**, and to restrict folders or write organization instructions, open **Capabilities**. You can save **Capabilities** only after you have saved a connection.